**Computer tools: actions change the interface**

Computer tools let Claude act on an interface by clicking buttons and typing text. Each such action changes the interface, but Claude doesn't inherently know in what way. A click on a button might navigate to a new page, or it might open a menu. Unless Claude can see what happened, it can't determine whether the action was successful, and it can't plan its next move effectively. This gap is the reason agents need environment inspection, meaning observation of the environment to understand the results of actions.